**Q: Our MCP servers live on an internal network. Can Claude call them from the API at all?**

Yes, through an MCP tunnel on Claude Platform. MCP stands for Model Context Protocol, and an MCP tunnel links a Claude Platform workspace to MCP servers that you keep private inside your own network. Once the workspace has a tunnel, you can call those servers from two places: Claude Managed Agents and the Messages API. The link is made by software you run on your side, which opens outbound-only connections, so requests reach your servers over a path your network started. Keep in mind that MCP tunnels on Claude Platform are currently a research preview on the Claude API, and you have to request access first.